How long to pause, what the ceiling is, and how much room remains can all be read from the headers of a rate-limited (HTTP 429) Claude API response. The leftover quota is in `anthropic-ratelimit-*-remaining`, and the limits themselves are in `anthropic-ratelimit-*-limit`. The pause, expressed in seconds, is the value of `retry-after`. That last header is missing when the 429 comes from the monthly spend cap, a case in which retries fail until access resumes.